Two days before a game release, Lena is fixing bugs with an AI coding agent, and she spends much of each hour waiting for responses. She is happy with the model she uses, Claude Opus 5.5, and would pay more this week to wait less.

The Claude Platform offers fast mode for Opus 5.5. Anthropic states that it gives up to 2.5x faster speeds at 2x standard pricing. The words "up to" matter: 2.5x is the ceiling of the speedup, while the price multiplier is a flat 2x. Standard Opus 5.5 rates are $4 / MTok for input and $20 / MTok for output, where MTok is a million tokens, so doubling them gives $8 and $40. Lena can weigh that doubled cost against the waiting time it removes from her release week.